A developer at a tutoring company wants one small service that can look up a Zoom meeting and then hear about it when it starts or ends. The Zoom plugin in anthropics/knowledge-work-plugins covers this in its guide "Retrieve Meeting Details and Subscribe to Events," where Pattern 1 combines the REST API with webhooks, which are HTTP requests Zoom sends to your server when events happen.

The guide's implementation is a Node.js Express server that loads three modules and parses JSON bodies:

```javascript
const express = require('express');
const axios = require('axios');
const crypto = require('crypto');

const app = express();
app.use(express.json());
```

It listens on port 3000 with two routes. `GET /api/meetings/:meetingId` fetches a meeting and starts tracking it, and `POST /webhooks/zoom` receives the events. `axios` makes the calls to Zoom, while `crypto` computes the hashes used to check incoming requests.